**BigID and Akto**

BigID and Akto are Claude Compliance API integrations that address sensitive data. BigID gives security teams visibility into every file shared with Claude and pinpoints which sensitive attributes are present the moment a risky file is uploaded. Akto gives visibility into Claude Enterprise chats, files, connectors and projects, and it detects prompt injection, sensitive-data exposure and policy violations.